**Questions and answers: webhook permissions on Claude Platform on AWS**

*Which AWS IAM actions control webhooks?*
Six actions, all under the `aws-external-anthropic` prefix. `CreateWebhook` authorizes `POST /v1/webhooks` and `ListWebhooks` authorizes `GET /v1/webhooks`. On a single webhook, `GetWebhook`, `UpdateWebhook`, and `DeleteWebhook` authorize `GET`, `POST`, and `DELETE` on `/v1/webhooks/{id}` respectively. `RotateWebhookSecret` authorizes `POST /v1/webhooks/{id}/regenerate_signing_secret`.

*Can `GetWebhook` retrieve a signing secret?*
No. Webhook signing secrets are write-only, and `GetWebhook` hands back metadata without the secret.

*Does granting `UpdateWebhook` allow secret rotation?*
Rotation has its own action. A principal that regenerates signing secrets needs `RotateWebhookSecret`.

*We deny `Create*`, `Update*`, and `Delete*`. Are webhooks frozen?*
Not completely. None of those three wildcards matches `RotateWebhookSecret`, so rotation is still permitted wherever it has been allowed. Shutting every write route under `/v1/webhooks` requires denying this set:

```text
aws-external-anthropic:CreateWebhook
aws-external-anthropic:UpdateWebhook
aws-external-anthropic:DeleteWebhook
aws-external-anthropic:RotateWebhookSecret
```

*Do other resources have leftover write paths too?*
Memory stores have one of a different kind. Denying `CreateMemoryStore`, `UpdateMemoryStore`, `ArchiveMemoryStore`, and `DeleteMemoryStore` blocks each write route under `/v1/memory_stores`. A principal with `CreateSession` can nonetheless attach a store to a session using the default `read_write` access, after which that session's agent is able to write to it.